**How `spoke` gets its value on each step**

`spoke` is a boolean in Anthropic's Python loop for reminding a quiet Claude agent (a beta pattern). It is reset to `False` for every response and flips to `True` when the loop prints a non-empty `text` block or a non-empty `thinking` block, the latter being a progress update under `display: "updates"`. A response holding only `tool_use` blocks leaves it `False`, and that step is silent.

```python
spoke = False
for block in response.content:
    match block.type:
        case "text" if block.text:
            print(block.text)
            spoke = True
        case "thinking" if block.thinking:
            print(f"[update] {block.thinking}")
            spoke = True
```